Stopping a migration of Claude Design projects to claude.ai artifacts does not halt everything at once. Projects that are already being published are left uninterrupted, while no additional ones begin publishing. When a member's request to stop an unfinished migration is accepted, the Compliance API logs it as `design_systems_migration_stop_requested`. Requests that are not accepted leave no record, and the feed at `GET /v1/compliance/activities` holds no more than one of these per migration.